A verdict comes first under the "PR Review" heading: a Recommendation of APPROVE, REQUEST_CHANGES or COMMENT. A Summary follows in 1-2 sentences on what the pull request does, and then a checklist titled "Actionable Feedback (N items)". The Detailed Review closes it with Code Quality (code patterns, readability, maintainability), Security, Suggestions (optional improvements) and Positive Notes (what was done well). This is the layout that `.claude/commands/review-pr.md`, the `review-pr` command in the anthropics/claude-cookbooks repository, prescribes for showing a review to the user.